Five minutes is the default time that a cached prompt prefix lives on Claude Platform, and each use of the cached content refreshes that lifetime without an extra charge. When requests arrive further apart, a 1-hour lifetime is available at a higher cache write price. Both durations belong to the feature that reuses a prefix from a recent request to lower processing time and cost, which is prompt caching.